**A cost check fails before the real call**

Before each request, a sailing forecast app measures the prompt's size on the Claude API's token counting endpoint. The payload includes `tool_choice: {"type": "tool", "name": "get_forecast"}`, which obliges Claude to call the app's forecast tool. After a model change, even the counting step returns a 400 `invalid_request_error`:

```text
tool_choice: type "tool" and "any" are not supported for this model.
```

The new model is one of the Claude models that don't support forced tool use, meaning a `tool_choice` that compels a tool call. They reject both forcing forms, `tool` and `any`, and the token counting endpoint applies the same check. Changing to `{"type": "any"}` therefore fails as well. The accepted types are `auto`, which is the default, and `none`. The developer moves to `auto`, asks for the forecast tool in a `user` message, and checks that Claude calls it.